# Handles: How an MCP Server Links Tool Calls Without a Session

An MCP (Model Context Protocol) server exposes tools that Claude can call, and those calls often come in a series where one tool needs something that another tool made. Older versions of MCP grouped such a series into an MCP session. The current version has no MCP sessions, so the server needs its own way to tell which calls belong together.

The MCP specification's term for the answer is a handle. A handle is an ID that the server gives Claude when a tool creates a record, such as an event or a shopping cart. Claude hands the ID back in later tool calls, and the server uses it to find the record. A coat check works the same way: the ticket you receive at the counter is what lets the attendant find your coat later.

OAuth sign-in does not replace a handle. It tells the server which person is using Claude, but it says nothing about which of that person's records is meant. Consider a room booking server where a staff member named Ana is planning both a team offsite and a client workshop. Her request to add a room could apply to either event.

Lacking a handle, the server has to guess. Suppose it defaults to the most recent event. Ana starts the offsite, then starts the workshop, then asks for room 3 for the offsite. The server books room 3 for the workshop, because the workshop is newer. Searching by name is also unreliable, since two events can have the same name.

Handles remove both failures. Every event has its own handle, and that handle never changes. Claude knows from the chat which event Ana means, so it sends the handle for that event.